`modelPricing` in Claude Code gained new keys in version 2.1.334: `cacheWrite5m`, `cacheWrite1h` and, for Haiku 5.5, `longPrompt`. The gateway's `pricing.overrides` received snake_case counterparts in the same release. Existing configurations were not broken, because the old keys still work.

```
modelPricing:       cacheWrite5m, cacheWrite1h, longPrompt (Haiku 5.5)
pricing.overrides:  cache_write_5m, cache_write_1h, long_prompt
```